# Worked example: which context window does a session assume?

In Claude Desktop on third-party (3P), a chat, task, or Code session assumes a context window. For an `inferenceModels` entry that doesn't set `supports1m`, the model ID decides the size. The four entries below come from different deployments, and none of them sets `supports1m`.

**Entry 1: `us.anthropic.claude-opus-5`.** Claude Desktop recognizes this ID as a model with a native 1M context window. Neither `supports1m` nor `prefer1m` is needed, and adding them leaves the assumed window unchanged. Claude Desktop versions earlier than 2.19675.0 have separate guidance for sessions on an LLM gateway. The Extended context topic of the Claude Code documentation lists the models that run with the 1M window by default.

**Entry 2: `us.anthropic.claude-opus-4-6-v1`.** This model has no native 1M window, so the session assumes 200K tokens.

**Entry 3: `research-route`, a gateway routing alias with no other fields.** The ID is unrecognized and `behavesAs` is absent. The result is again 200K tokens.

For entries 2 and 3, an administrator can set a larger context window for the model, provided the deployment accepts 1M-token requests for it.

**Entry 4: `research-route` with `behavesAs` set.** The `behavesAs` field names the Claude model behind an ID that Claude Desktop can't identify. When sessions reach the model through an LLM gateway, the assumed window is that of the named model. The field has a second effect in the picker, which now shows the named model's **Effort** control for the alias.